A language-learning startup has Claude write hundreds of practice dialogues in a single turn, with `max_tokens` set far below the total length. Its code continues a cut-off response exactly once and then marks the job complete. Teachers report that the last chapters are still missing.

The code uses Resumable Messages, the beta Claude API feature (header `resumption-2026-10-08`) that finishes a paused response in a later request with a resumption token, but it assumes that one continuation is enough. A resuming request can itself pause. When the output is large compared to `max_tokens` or to the server timeout, one turn can need several resuming requests.

The fix is a loop: after each pause, add the new complete blocks, send the new token, and treat the turn as finished at `stop_reason` `end_turn`. The SDK's automatic resuming does this too, up to a limit that the developer sets per turn.